The **Certificates** section on an MCP tunnel's detail page in the Claude Console is where an organization admin registers a CA certificate (MCP tunnels are in research preview on Claude Platform). Click **Add certificate** to open a modal window, then supply a `.pem`, `.crt`, or `.cer` file through **Choose file** or by dragging it onto the text area, or paste the PEM block. Click **Add certificate** again to submit. The list then shows the fingerprint and expiry. Files over 8 kB, private-key material, and content other than a `BEGIN CERTIFICATE` block are not accepted.